**Which Managed Agents event carries my lookup results?**

*My custom tool has finished querying our wiki and I have three hits. What kind of event do they ride back in, and does each hit need anything special?*

Send them in a tool result. In Claude Managed Agents, a `user.custom_tool_result` event is one example of a tool result that can hold `search_result` blocks, the content type for passages labeled with a source and title. Each of your three blocks must include `citations`, with `enabled` set to `true`:

```json
{
  "type": "search_result",
  "source": "https://example.com/article",
  "title": "Article Title",
  "content": [{ "type": "text", "text": "The actual content of the search result..." }],
  "citations": { "enabled": true }
}
```

A `user.message` event won't accept these blocks. Also note that the agent's `agent.message` events don't include citations, even with this setting on.